**`code_execution_20260120` and REPL state persistence**

`code_execution_20260120` is a version of the code execution tool in the Claude Messages API. Compared with `code_execution_20250825`, it adds REPL state persistence, a capability that `code_execution_20260521` has as well. REPL state persistence means that the state of the Python interpreter, variable bindings for example, persists across requests that reuse the container. It applies with programmatic tool calling.

```json
{
  "type": "code_execution_20260120",
  "name": "code_execution"
}
```